At a biotech company on a Team plan, a research associate tries to store her key for an outside data service and learns that her organization doesn't permit it. She wants to know whom to ask and what to ask for.

Saving API keys for plugins in Claude Science (beta) depends on an organization-level toggle named **API keys for plugins**. When the organization doesn't allow these keys, she should ask an Owner to turn that toggle on. The Owner finds it in **Organization settings > Capabilities**, at `https://claude.ai/admin-settings/capabilities`.

With the toggle on, she can save her key for a site listed in **Settings > Capabilities > Credentials**, or on the card under Claude's reply. The key stays out of her messages throughout.